**Q: I've picked my folder and switched on my connectors, so Claude Cowork has what it needs. I shouldn't have to tell it where to look as well, right?**

You should still tell it. Choosing where the context lives (a folder in the desktop app, otherwise a project) and turning on connectors are setup steps, while naming the inputs is a job for the prompt itself. A good Claude Cowork prompt says which folder, which channels, which date range and which application to use.

Cowork is only as good as the context you point it at. A request to summarize recent discussion leaves the inputs open, whereas one that lists the channels and gives a date range directs Claude to the material you mean.